Pressure simulations for a water utility's pipe network run for minutes while engineers keep chatting with an assistant on Claude Opus 5.6. The developer notices two situations. Sometimes nothing useful remains to do until the numbers arrive. At other times an engineer just needs a reply. She worries that a reply might abandon the simulation.

Async tools on the Claude Messages API cover both. After the app answers the slow call with a `tool_result` marked `status: "running"`, Claude Opus 5.6 can pause in two ways:

- It calls the wait tool when it has nothing else to do or say until a result arrives. The application declares this tool in `tools` and answers it.
- It ends its turn, for example to answer the engineer.

Neither one closes the simulation's call, which keeps running until its outcome arrives in a later message. Her loop should handle both.